Giving a group its own Claude Code managed settings, replacing them later, or deleting them happens through the beta Claude Code Managed Settings API. So does setting, replacing, or clearing the defaults that everyone else gets, reordering groups, and moving between by-group and organization-wide application. An Enterprise Admin API key is allowed to do all of this by one scope, `write:claude_code_managed_settings`, which has effect only in the organization that the key was created in.